Collibra's MCP server, which links AI assistants to an enterprise data intelligence platform, is described in its Claude marketplace listing as "Governance-aware and built for data stewards, analysts, and engineers alike." That description makes two claims about the Collibra plugin. One is that the server is governance-aware, and the other is that it has three intended groups of users: data stewards, analysts and engineers.